To insert a schedule in Zoom Scheduler, the granular OAuth scope is `scheduler:write:insert_schedule`; to patch one it is `scheduler:update:patch_schedule`, and to delete one it is `scheduler:delete:delete_schedule`. Reads follow the same naming, with `scheduler:read:get_schedule` for a get and `scheduler:read:list_schedule` for a list. The operation is spelled out again in the resource name, and an `:admin` suffix may be added to each. The Zoom plugin's `granular-scopes.md` file lists them under "schedules".